**Letting the model see a failed weather request (MCP, Ruby)**

When the weather service does not deliver usable data, the Ruby weather server from the Model Context Protocol (MCP) tutorial reports the failure as a tool result flagged as an error. The client gets that result, and the model can read the reason for the failure. A state with no active alerts is not treated this way; it yields an empty list. For real failures, the tools return `error_response`, as `get_alerts` does here:

```ruby
data = make_nws_request("#{NWS_API_BASE}/alerts/active/area/#{state_code}")
return error_response("Unable to fetch alerts for #{state_code}.") unless data.is_a?(Hash) && data["features"]
```